Newcomers keep messaging Olu to ask when his Model Context Protocol (MCP) Working Group meets and whether beginners can bring basic questions. He answers each one by hand.

The Operations section of the charter template in SEP-2149 (a Final process proposal created 2025-01-15) is where a group documents its current meeting approach. Its example looks like this:

| Meeting | Frequency | Duration | Purpose |
| - | - | - | - |
| Working Session | Weekly/Biweekly | 60 min | Technical discussion, proposal review |
| Office Hours | Monthly | 30 min | Open Q&A for newcomers and observers |

Olu can adapt these rows to what his group really does and point people to the charter. The cadence shown is only an example: Leads set frequency, format and duration, and the general meeting requirements and communication channels come from the governance rules (Sections 1.6 and 1.7).